# Silent Callback or Error Code: Two Zoom Windows SDK Authentication Failures Compared

The Zoom plugin in Anthropic's knowledge-work-plugins repository separates two authentication failures in Zoom Meeting SDK apps for Windows, depending on what the callback `onAuthenticationReturn()` does.

**When the callback never fires,** authentication times out, and the plugin's checklist prescribes a Windows message loop. `PeekMessage()` is called with `PM_REMOVE`, each message goes through `TranslateMessage()` and `DispatchMessage()`, and the loop belongs both in the authentication wait and in the main event loop.

**When the callback fires with a non-success code,** the code identifies the problem. JWT here means the JSON Web Token that the app authenticates with.

| Code | Enum | Meaning | Solution |
|---|---|---|---|
| 0 | `AUTHRET_SUCCESS` | Success | None needed |
| 1 | `AUTHRET_KEYORSECRETEMPTY` | JWT or app secret is empty | Verify the token string is not empty |
| 2 | `AUTHRET_JWTTOKENWRONG` | Invalid JWT format or signature | Regenerate the token and verify app credentials |
| 3 | `AUTHRET_OVERTIME` | JWT expired | Regenerate with a fresh timestamp |
| 4 | `AUTHRET_NETWORKISSUE` | Network connection problem | Check firewall, proxy settings and internet connection |
| 16 | `AUTHRET_CLIENT_INCOMPATIBLE` | SDK version incompatible with the Zoom service | Update the SDK to the latest version |

For error codes, the checklist adds five checks. The token should have three parts separated by dots and should have been generated within the last hour. The app's SDK Key and Secret should match those used to generate it. The system clock must be accurate, since JWT validation is time-sensitive, and no firewall should block `*.zoom.us` or `*.zoomgov.com`.